**Worked Example: From Alzheimer's Targets to PSEN1 Genetics with Claude's Open Targets Connector**

A neuroscience researcher in early discovery wants to know which therapeutic targets have the strongest evidence of association with Alzheimer's disease. She plans to query the Open Targets Platform, which builds and scores target-disease associations from publicly available datasets.

**Step 1: Connect.** As an individual Claude user, she goes to Settings > Connectors, finds "Open Targets" and clicks "Connect".

**Step 2: Rank the targets.** Her opening prompt is:

> What are the top five targets associated with Alzheimer disease?

The Platform supplies a list ordered by overall association score. With the ranking comes a breakdown of the evidence across multiple data types, which shows her what kinds of support lie behind the associations. She is free to continue with questions about the targets or the evidence.

**Step 3: Look at the genetics.** Her interest turns to PSEN1 and early onset Alzheimer's disease. She wants to see which genome-wide association studies (GWAS) have been conducted, so she asks:

> Do you have any GWAS evidence for PSEN1? What studies are there?

Here the Platform can list the studies and credible sets that contain PSEN1. The listing can include variant-level information, study metadata and links to the original publications, and she can query those studies and credible sets further.

Both questions work through one connector because the Platform holds more than scores. It also integrates annotation on targets, diseases and phenotypes, drugs, variants, GWAS and molecular QTL studies, and credible sets, together with their most relevant relationships.